A launch that involves loot boxes or in-game currency raises five areas for legal review. State gambling law covers games-of-chance vs. games-of-skill lines and sweepstakes promotions law. Odds disclosure covers CA AB 2476-style rules and Chinese, Korean, Belgian and Dutch regimes. The rest are FTC dark-patterns guidance, platform-store policies (Apple, Google, console) and the ESRB / PEGI descriptors In-Game Purchases, Loot Boxes and Real Gambling. Together these form the gaming sector overlay in the launch-review skill of the product-legal plugin, in Anthropic's claude-for-legal repository.